Credentials and query parameters never appear in the repository URLs that the Claude API's compliance feed reports for a newly created Claude Code agent, because only the scheme, host and path are kept. No more than 100 default repositories are listed. If the agent was granted more, the list is capped and `default_source_urls_truncated` is set to true to show that some are omitted. The list is `default_source_urls`, found on `ccr_agent_created` activities from GET `/v1/compliance/activities`.